**Should every Claude response be appended to `messages` in an async-tools loop, whatever it contains?**

Two kinds stay out. This applies to a Messages API loop that answers slow calls with `"status": "running"` and sends outcomes later. First, skip a response whose `content` is empty. Second, when `stop_reason` is anything other than `tool_use` or `end_turn`, end the loop without storing the response. `max_tokens` is an example: it can cut a tool call short. In Python, inside the loop function:

```python
if response.stop_reason not in ("tool_use", "end_turn"):
    print(f"Claude stopped early: {response.stop_reason}")
    return
```

At the point where you store a response, guard against the empty case:

```python
if response.content:
    messages.append({"role": "assistant", "content": response.content})
```